The minutes-calculation use case is a guide titled "Minutes Calculation for Billing" in the general skill of the Zoom plugin, a partner-built Claude plugin kept at `partner-built/zoom-plugin` in the anthropics/knowledge-work-plugins GitHub repository. Its file is `skills/general/use-cases/minutes-calculation.md`. The guide explains how to track and calculate usage minutes for Zoom Video SDK sessions and for Zoom Meeting SDK meetings, so that a developer can produce billing projections, manage costs and optimize them.